**Q: We run some workers ourselves, separate from the sandbox Helm chart. Do they need special handling before we upgrade self-hosted Claude Managed Agents?**

They do. For workers outside the sandbox chart on Kubernetes, or outside the stack on Docker Compose, stop each of their sessions gracefully. Do this after clients have stopped sending messages and running sessions have finished, and before you stop the sandboxes.

Check the destination of those stop requests. They must go to your own server, not to `api.anthropic.com`.

Sending the requests isn't the end of the step. Watch the work items and move on only when none of them is in the `stopping` state.